A custom connector that has been added to a Claude Team or Enterprise organization still needs a step from each user, who individually connects to it and enables it. This per-user connection ensures that Claude can only access the tools and data that particular user has access to. One exception applies: when the connector uses a shared credential such as an API key, everyone who uses the connector gets that credential's access.